**Weird one: my SSH sign-in from Claude Desktop on Windows failed, then it connected, and now the permissions on my private key look different. Did the app change them?**

It may well have. The OpenSSH `ssh` client on Windows ignores a private key file that any account other than you, SYSTEM, or Administrators can read. After a sign-in for an SSH remote session fails because of such a file, Claude Desktop tightens the file's access list where it can and connects again.

To confirm, open `ssh.log` in Claude Desktop's logs directory, which records the access list before and after the change. The tightened list stays in place even if `sshTransport` is later set to `builtin` to use the app's built-in SSH client.